**Single-change rounds cannot see combinations**

Changing the model in round one, effort in round two and thinking in round three never measures those three Claude API settings jointly, and it never tries other changes as a group. An eval hill-climb loop works this way, so for a speed goal it is kept for storing state and for climbing prompt text after model and effort are locked. The joint measurement, followed by combined changes on the best performers, is the job of a latency search.